**Q: Checking my understanding of the road trip planner quickstart: if someone sends their own request naming a model that isn't in the dropdown, the app won't run my agent on it. Correct?**

Correct. The app's model picker works by adding a `model` override when it creates a Claude Managed Agents session. Before that override reaches `sessions.create`, it is checked against the picker's list in `src/lib/models.ts`. A caller therefore cannot run your agent on a model you did not offer.

The README for `managed-agents/roadtrip-planner` (in anthropics/claude-quickstarts) counts this as one of three protections that need to stay in a fork, alongside the session ownership check and the check that `/api/*` requests come from the app's own page.